Restyling a controlled document into the house look makes it wrong, not nicer, according to the Claude for Manufacturing plugin. An 8D report shows why: its eight disciplines go to a customer against a contractual format, on the plant's or the customer's own template. For that reason the root-cause-capa skill instructs Claude never to apply the house look to an 8D or any other controlled document, and it cites the plugin's shared `artifact-style.md` file as the basis for this rule.